**Briefing: Ask Claude, Anthropic's internal knowledge assistant**

*What it is.* Ask Claude is a knowledge assistant that Anthropic developed for its own employees. It connects to all of the company's documentation sources through MCP (Model Context Protocol) integrations. Anthropic describes it in the Human Resources example of its Enterprise AI Transformation Guide.

*Where it fits.* The guide says that Anthropic teams from Engineering to People Operations use Claude for agents that work across long time horizons, for managing in-depth knowledge bases and for function-specific tasks, all with the same core agentic building blocks.

*Use in onboarding.* New hires turn to Ask Claude for questions they might hesitate to put to colleagues. Anthropic's examples are "What does this acronym stand for?" and "How do I get an employee verification letter?"

*Reported results for employees.* According to Anthropic, questions that once meant submitting a ticket and waiting days for a resolution now get answered in minutes. The company also reports a significant improvement in new hires' time to productivity: with instant access to institutional knowledge, employees can become effective contributors within their first week.

*Reported results for the people operations team.* Anthropic calls this team lean and says Ask Claude cuts its ticket volume substantially. The stated effects are that burnout is prevented and that HR professionals can spend time on higher-value work such as strategic planning and employee development.

*Who benefits most.* Anthropic singles out technical teams as particular beneficiaries, because they can debug issues and find technical documentation without waiting on IT support queues.